Accounts, balances, categories, institutions and investments each appear in a tool name in one Claude finance plugin: `list-accounts`, `list-balances`, `list-categories`, `list-institutions` and `list-investments`. Two further tools name transactions, `list-transactions` and `list-unusual-transactions`, and the last is `list-utilities-insights`. Together these make up the eight tools shown on the Claude marketplace listing for Moneytree.